**Q: I share code between plugins, so one of my hooks calls a script through `../shared/`. It runs fine in my checkout. Will the Claude plugin directory accept that?**

It won't. Validation in the developer portal blocks paths that leave the plugin folder, the folder containing `.claude-plugin/plugin.json`. Every file that a hook, an MCP server command, or a script uses must be inside that folder, and every component path in `plugin.json` must point inside it. People who install the plugin get only that folder.

The report's title depends on where the path appears:

- **Path climbs out of the plugin**: a `plugin.json` path with `..`
- **Command reaches above the plugin folder**: a path in a command or script that climbs out with `..`

Copy the shared script into the plugin folder, update the path, push, and select **Re-validate**.